The `oncall-setup` skill in Anthropic's oncall-kit, which guides Claude through a five-phase on-call setup, has Claude work out the current phase from what exists on disk:

- No `STACK.md`: Phase 0, Discover.
- `STACK.md` exists but there are no draft references: Phase 1, Mine.
- Drafts exist and `ONCALL.md` has unfilled `{{...}}` policy blanks: Phase 2, Interview.
- `ONCALL.md` is complete but `eval/replay-results.md` is missing: Phase 3, Validate.
- The replay passed and routines are not yet installed: Phase 4, Install.